An accountant's in-house developer, Ravi, needs a small tool that sends quarterly reports to Claude Platform, shows which ones are already there, and removes last year's set. The rest of his code already calls methods under `client.beta`.

The beta Files resource of the Anthropic TypeScript SDK has a method for each step. `client.beta.files.upload({ ...params })` calls POST /v1/files and returns `BetaFileMetadata`. `client.beta.files.list({ ...params })` calls GET /v1/files and returns `BetaFileMetadataPageCursor`. `client.beta.files.delete(fileID, { ...params })` calls DELETE /v1/files/{file_id} and returns `BetaDeletedFile`.

```ts
const uploaded = await client.beta.files.upload({ ...uploadParams });
const files = await client.beta.files.list({ ...listParams });
const deleted = await client.beta.files.delete(fileID, { ...deleteParams });
```

Only the delete call takes a file ID as its first argument. Upload and list take just the parameters object.